On a shared Linux build server, an infrastructure engineer wants two things from Claude Code. The child processes it launches should be separated from other processes on the machine, and one session should not be able to invoke scripts without limit.

Claude Code 2.1.98 (April 9, 2026) added a control for each. The first was subprocess sandboxing with PID namespace isolation, meaning that subprocesses are isolated at the level of process IDs. It has two conditions: the platform is Linux, and the environment variable `CLAUDE_CODE_SUBPROCESS_ENV_SCRUB` is set. The second was the environment variable `CLAUDE_CODE_SCRIPT_CAPS`, which limits script invocations per session. The engineer sets `CLAUDE_CODE_SUBPROCESS_ENV_SCRUB` to get the isolation and uses `CLAUDE_CODE_SCRIPT_CAPS` for the per-session limit. The release note described the isolation for Linux only.